**Two kinds of work order in one downtime record**

A breakdown can involve both a production job that was interrupted and a maintenance ticket, and the downtime record contract of the claude-for-manufacturing plugin keeps them apart. The ticket never goes under the generic name `work_order`; it goes in `maintenance_wo`. The interrupted job is stored twice, once normalized and once as originally written, with the verbatim copy null whenever the normalized value is null. Those two fields are `production_wo` and `production_wo_verbatim`. None of the three is required.